**I assume the provider files in Claude for Financial Advisors only apply to the subagents, and an inline read in the estate brief can skip them. Correct?**

That's mistaken. When the estate-and-tax-brief skill has Claude finish a read inline, for example because the dispatched subagent failed, the inline read follows the plugin's provider file for that system wherever one exists, just as the dispatched read would have. The skill spells out the order. Before its first call, Claude lists `${CLAUDE_PLUGIN_ROOT}/providers/`. If that directory holds a folder named for the system being read, Claude reads every file in that folder and follows it for the whole read.